Combining `client.Files.Upload` with `ExpiresInSeconds` creates a temporary file in the Claude Files API. The Go pattern opens the file, checks the error, defers the close, uploads, checks the error again, then reads the ID and expiry:

```go
report, err := os.Open("report.pdf")
if err != nil {
    log.Fatal(err)
}
defer report.Close()

temporary, err := client.Files.Upload(ctx, anthropic.FileUploadParams{
    File:             anthropic.File(report, "report.pdf", "application/pdf"),
    ExpiresInSeconds: anthropic.Int(86400),
})
if err != nil {
    log.Fatal(err)
}
fmt.Println(temporary.ID, temporary.ExpiresAt)
```

It runs on SDK 1.65.0 or later with no beta header. The expiry is unchangeable afterward and doesn't guarantee deletion.